Either an approaching expiry or a rejected request can make a sandboxed client switch to a customer's newer OAuth access token in Linked billing, a Claude Platform OAuth beta feature. After a `401` caused by the old token, a client can load the new one from disk and send the request with it, though the TypeScript or C# SDK used alone lets that particular request fail. As expiry nears, the Anthropic SDK checks the disk again within the final 2 minutes, a window that shrinks to 30 seconds in Java. The window is measured against the `expires_at` field of the credentials file.